# Design note: controlling MCP servers in Claude Code across an organization

Developers add MCP (Model Context Protocol) servers, which connect Claude Code to external tools, at one of three installation scopes. Local, project and user scope differ in which projects load the server and whether the team shares the configuration. Beyond those, administrators can deploy or provide servers for every user through managed configuration.

**Providing a standard definition.** A server listed in the `managedMcpServers` managed setting outranks local, project and user scope, plugin-provided servers and claude.ai connectors. If any of those duplicates it, Claude Code connects the organization's version. The behavior needs Claude Code v2.1.259 or later.

**A side effect to plan for.** Project-scoped servers come from a repository's `.mcp.json`, and interactive sessions ask for approval before using them. When `skipDangerousModePermissionPrompt` is set in managed settings, or in a person's user settings, a session started in the `bypassPermissions` permission mode skips that approval prompt.

**Keeping a project server out when no prompt appears.**

- `disabledMcpjsonServers` blocks each server added to it, whatever the permission mode.
- `--setting-sources` can exclude project settings entirely. Agent SDK applications use the `settingSources` option for this.
- `--strict-mcp-config` has Claude Code load the servers given with `--mcp-config` and pass over the ones configured in places such as `.mcp.json`. Claude Code v2.1.246 or later is required for it to skip the approval prompt for the project-scoped servers it isn't loading. How the flag behaves under a `managed-mcp.json` file is a separate case.